Checking competitor prices eats a morning each week at a camping-gear wholesaler. A developer wants an agent to look things up online, click through sites, operate an old desktop inventory program, run scripts, update a text report and carry notes forward, all through the company's Google Cloud project.

Tool use on Claude Models on Google Cloud (Google managed) includes a tool for each job:

- Web search tool: looking things up online
- Browser use tool: clicking through sites
- Computer use tool: operating the desktop program
- Bash tool: running scripts
- Text editor tool: updating the report
- Memory tool: keeping notes

The design has to avoid several neighbors of these tools. The server-side code execution, web fetch and advisor tools are not supported on this platform, although web search is. Agent Skills, the MCP connector, programmatic tool calling and Claude Managed Agents are unsupported as well.